`OEE thresholds` is an optional line in the Claude for Manufacturing config profile that sets the colours of the morning report's floor view. It can be written as a shared value or as an override for one site:

```markdown
- **OEE thresholds:** good at or above 75%, poor below 60% - confirmed by <name or role>, <date>
```

If a profile has no such line, the report falls back to those same figures, good at or above 75% and poor below 60%, and states that they are not confirmed.